Rosa runs a two-van pest control business and checks her email over coffee before the first job. She wants to know what came in overnight without spending half an hour on it. The inbox-manager skill in Anthropic's Small Business plugin (in the GitHub repository anthropics/knowledge-work-plugins) is built around a short morning summary called the digest. Its digest format reference calls the digest "the product" and treats everything else the skill does as upstream of it.

The target is ninety seconds of reading. If Rosa's digest takes longer than that, the reference puts the fault in the triage, meaning the sorting of emails into what needs her and what doesn't. In its words, "the triage was too loose, not the format too tight."